In the build pipeline of a role-playing game, Claude writes lines of dialogue for village characters, and the lines are stored in files that a custom font renderer displays. One programmer, having read that Claude's text is marked as machine-written, adds a cleanup script to strip zero-width and other invisible characters so that the renderer won't draw empty boxes.

The script targets something the marking doesn't produce. Anthropic's text watermark, carried by text from supported Claude models on supported platforms, adds no hidden characters to the output. It also adds no tokens, the units in which a model's text is counted, so a line of dialogue has no extra tokens appended or inserted for the watermark. The programmer has no watermark characters to filter out and no watermark tokens to make room for when sizing dialogue lines.